Claude Platform on AWS exposes the same API endpoints as the first-party Claude API. A request differs in three respects. The base URL uses the hostname `aws-external-anthropic.{region}.api.aws`. Authentication comes from AWS, either SigV4 request signing or an API key. The `anthropic-workspace-id` header identifies the workspace that the request targets.